In a home-repair app, long how-to articles sit on one side and short typed questions such as "why is my tap dripping?" arrive on the other. The developer copied the call that processes articles and reused it unchanged for the questions.

One argument should differ. The app uses Voyage AI embeddings, vectors that represent the meaning of text; Claude Platform's guide covers Voyage AI because Anthropic has no embedding model. For semantic search or retrieval, `embed()` in the `voyageai` Python package takes an `input_type` that says which role the text plays. Stored content gets `"document"`, and the user's search gets `"query"`:

```python
import voyageai

vo = voyageai.Client()

articles = ["Replace a worn washer to stop a leaking faucet.", "Bleed a radiator that stays cold at the top."]
question = "why is my tap dripping?"

doc_embds = vo.embed(articles, model="voyage-4", input_type="document").embeddings
query_embd = vo.embed([question], model="voyage-4", input_type="query").embeddings[0]
```

Both calls use `voyage-4`.